**Q: I'm building something where one agent hands work off to another. Does the LaunchDarkly plugin for Claude model that kind of routing?**

It does, with the agent-graphs skill. That skill creates and manages agent graphs, which the LaunchDarkly plugin defines as directed graphs of configs connected by edges with handoff logic. The configs are linked by directed edges, and those edges carry the logic for passing work along. The skill is meant for building multi-agent workflows where configs route to each other. Like the plugin's other skills, it can be invoked directly by name:

```
/launchdarkly:agent-graphs
```